During a code review, a teammate asks what a pinned snapshot of a Claude model is and how it relates to an alias or a plain model ID. The three terms do not require three separate searches. Anthropic explains how each of them works in one place, at https://platform.claude.com/docs/en/about-claude/models/model-ids-and-versions. That Claude Platform page carries the title "Model IDs and versioning".